**What a follow-up request with `tool_result` costs**

`tool_result` is the content block a client uses to return tool output to Claude. Under a task budget (the advisory `task_budget` allowance, in beta on the Claude API with `task-budgets-2026-03-13`), a request that appends one is charged for the result itself, because it is new content, and for the thinking, tool calls or text that Claude produces afterward. The earlier messages resent ahead of it are not charged a second time.

```json
{
  "role": "user",
  "content": [
    {
      "type": "tool_result",
      "tool_use_id": "toolu_01",
      "content": "<2,800 tokens of npm audit output>"
    }
  ]
}
```